A reply or meeting invite that Claude drafts in Outlook waits in the compose or appointment form until the user clicks Send. That holds for every draft, since the Claude for Outlook add-in does no sending through its own mailbox access. One distinction matters: a connector, Microsoft 365 for example, works apart from that access and can send mail, messages, or invites. For the add-in itself, the permission it leaves unrequested is named `Mail.Send`.